In the Claude Messages API async tools error `only when the call's tool is a custom tool that the request defines`, the leading path identifies the call's running result. That result can be an old one, even when the request sends no new result. Here the path names the first block of the third message:

```text
messages.2.content.0: a `tool_result` can set `status: "running"`, or follow an earlier result of the same call, only when the call's tool is a custom tool that the request defines.
```